Changing an agent yields a new version of that same agent because `claude-lock.json` remembers which resources the declaring files became. In the claude-quickstarts OpenShell demo for Claude Managed Agents, those files are `environments/self-hosted.yaml` and `agents/openshell-demo.md`, the latter holding configuration in frontmatter and the system prompt in prose. Since every reader creates their own resources, that repository ignores the lockfile, while users' own projects should commit it. The command that displays a plan, creates the resources upon approval, and writes the IDs is `ant apply`.